**`installationPreference` (Claude Desktop on 3P)**

`installationPreference` controls how the plugins of a marketplace reach users in Claude Desktop on 3P. It has four values. `"available"` is the default and lets users install what they want. `"auto_install"` and `"required"` install plugins automatically, though some marketplaces need a pin (a fixed version) for that. `"by_plugin"` gives each plugin its own level and requires Claude Desktop 20.3155.0 or later.

```json
"installationPreference": "available"
```